To let an agent's tool call an internal service while limiting it to what you have already set up, run the tool where those limits apply. In Claude Managed Agents (beta), code inside a self-hosted sandbox gets the sandbox's configured network egress, credentials and internal services, and nothing more. Serving a custom tool (a tool your own code runs) from the sandbox's worker gives the tool exactly that access.